A museum's visitor guide adds a short note, "Visitor is now in Gallery 3," whenever it talks to `claude-opus-5-6` on the Claude API. The developer puts that note at the front of every user message, including the ones that carry answers about exhibits and opening hours.

In a user message that returns tool output, every `tool_result` block (the answer to one of Claude's `tool_use` requests) must come before any text content. The note can stay, but it moves to the end.

```json
[
  {"type": "tool_result", "tool_use_id": "toolu_01", "content": "Exhibit details"},
  {"type": "tool_result", "tool_use_id": "toolu_02", "content": "Cafe open until 5"},
  {"type": "text", "text": "Visitor is now in Gallery 3."}
]
```

Two formatting rules keep parallel tool use, meaning several tool calls in one response, working. No text appears ahead of the results, and all results return in one user message.